Aisha, a junior web developer, has a shared-browsing support feature running on her laptop over a plain, unencrypted address. The live site for her employer's garden supply shop is still served the same way, and she wonders whether she can release the feature there as it is.

She cannot. The Zoom Cobrowse SDK allows HTTP only for loopback or local development, and production must use HTTPS. Her laptop setup falls within the development exception, but the public site has to be served over HTTPS before customers start sessions on it.

The same rule appears in the troubleshooting advice of the SDK's get-started guide in the Zoom plugin: when a connection fails during testing, check that HTTPS is being used, or a loopback host for development.